A theatre box-office assistant tells its summarizer to always keep seat numbers, using custom `instructions` on its automatic-summary setting. The team now wants to hold conversations in message threads, the append-only conversations that the API stores, and reuse that setting unchanged.

A thread will reject it. Threshold compaction (beta), set by the `compact_20260112` edit, has a single accepted form on a message thread: `pause_after_compaction` must be `true` and `instructions` must be absent. Adding a `trigger` is allowed. Every other form of the edit gets a 400 error.

```json
{
  "type": "compact_20260112",
  "trigger": { "type": "input_tokens", "value": 100000 },
  "pause_after_compaction": true
}
```

This form is offered on the Claude API, Claude Platform on AWS, and Claude in Microsoft Foundry. Each request of the thread also needs the beta headers `message-threads-2026-08-12` and `compact-2026-01-12`.